The `binder-gauntlet` skill, part of the Binder Gauntlet miniprotein binder design guide in Anthropic's anthropics/life-sciences repository, asks for three structural controls: the binder folded alone, a shuffled-sequence control, and the target's natural partner as a positive reference. The guide's step catalogue counts these as further runs of step 3, complex re-prediction, which is the GPU step where a structure predictor folds the sequences it is given. The inputs are small FASTA files, and the catalogue says to batch them together rather than give each control a run of its own.